**Is there a way to see who enabled a federation rule for a particular workspace?**

Look at `created_by_actor_id` on the Claude API's `FederationRuleWorkspace` object, the record returned by `POST /v1/organizations/federation_rules/{federation_rule_id}/workspaces` when a workload identity federation rule is enabled for a workspace. The field holds the tagged ID of the actor that enabled the workspace for the rule, and that ID has the form `user_...` or `svac_...`. It isn't guaranteed to be filled in: the type is string or null, and the ID appears only if the actor is known. Pair it with `created_at` on the same object to learn when the enablement happened.